**Skill scanning for Claude plugins (Enterprise)**

Skill scanning checks Claude plugins for malicious content. It applies on the Enterprise plan when the organization has it turned on, and the check happens when a plugin is installed or updated. There are two kinds of finding. A plugin with malicious content is blocked, and a plugin that may carry risk shows a caution banner.